**I'm mapping out what the ShipBob connector exposes to Claude for stock data. Which inventory tools does it have?**

The ShipBob connector for Claude has eight inventory tools, arranged as four pairs. The base tools are `inventory-get-inventory`, `inventory-get-inventory-level`, `inventory-get-locations` and `inventory-get-lots`, and each one has a counterpart whose name ends in `-by-inventoryid`. The full set is:

```
inventory-get-inventory
inventory-get-inventory-by-inventoryid
inventory-get-inventory-level
inventory-get-inventory-level-by-inventoryid
inventory-get-locations
inventory-get-locations-by-inventoryid
inventory-get-lots
inventory-get-lots-by-inventoryid
```

The naming pattern holds across all four pairs, so `inventory-get-lots` is matched by `inventory-get-lots-by-inventoryid` in the same way that `inventory-get-locations` is matched by `inventory-get-locations-by-inventoryid`. Every tool in this group begins with the `inventory-` prefix.